**Does signing in with Claude work on the Anthropic managed Google Cloud offering? What about MCP tunnels?**

*I'm scoping an app and want to catch gaps early.*

Neither is available on Claude Models on Google Cloud (Anthropic managed). These four features are among those it doesn't support:

- Signing in with Claude (beta)
- MCP tunnels
- Linked billing (beta)
- Workload authorization grants (beta)

Signing in with Claude has an alternative route. Create your app in an organization on the first-party Claude API, which is where you can support that feature.

Keep MCP tunnels distinct from the MCP connector when scoping. The MCP connector (beta) is supported on Claude Models on Google Cloud (Anthropic managed), while MCP tunnels are not.